A JSON parse error on streamed tool input does not have to crash a Claude API client. The safe routine is to accumulate all fragments, guard the parse, and handle input that fails, for instance by returning it to Claude. Failures happen when the API has not buffered or validated the input, or when a response ends with stop reason `max_tokens` in the middle of a parameter. Both risks come with fine-grained tool streaming, enabled by `eager_input_streaming`.